A wealth adviser changes an assumption in a client projection and notices that one output never moves. No cell shows an error message, so she has no obvious place to start.

Several formula-level checks in the audit-xls skill address faults like this. The skill sits in the earnings-reviewer plugin of Anthropic's GitHub repository anthropics/financial-services, and it runs these checks at all scopes: selection, sheet and model.

One candidate for her frozen output is a pasted-over formula, a cell that looks like a formula but is actually a hardcoded value. Another is a hidden row or tab, which could contain overrides or stale calculations. The skill also directs Claude to look for circular references, whether intentional or accidental; broken cross-sheet links, which refer to cells that moved or were deleted; and unit or scale mismatches, such as thousands mixed with millions or percentages stored as whole numbers.